Two practices improve a draft from Claude Cowork in the "Write in my voice" workflow. The first is adding an example to match: the person drops a piece they like into the working folder, and Claude matches its structure and voice. The second is asking Claude to flag uncertainty by adding this to the prompt:

```
flag anything you're not confident about
```

The flags show where to look first during review.